Claude Opus 5.6, with the id `"claude-opus-5-6"`, is the recommended default for Claude API requests written with the Anthropic Go SDK, and it applies unless a different model is specified. `"claude-fable-5-2"` is the id to use when Fable, or the most powerful model, is wanted. Either id goes in the `Model` field of `anthropic.MessageNewParams` as a string.

```go
Model: "claude-opus-5-6",
```